Carlos, a front-end developer, has free evenings and wants to help with the redesigned Model Context Protocol (MCP) inspection tool. He needs to know which parts were under active construction and whom to approach about each.

The MCP Inspector V2 Working Group charter adopted on 2026-04-11 listed three work items as In Progress:

- The Web Inspector UI, made of Mantine/TypeScript "dumb" components with real MCP/Core interfaces, was owned by Cliff Hall and Ola Hungerford.
- The Inspector Core shared-code architecture, which provides common MCP and protocol interfaces for all front-ends, was owned by Bob Dickinson.
- The CLI Inspector and TUI (terminal UI) Inspector were also owned by Bob Dickinson.

Browser components are Carlos's strength, so Cliff Hall (GitHub `@cliffhall`) and Ola Hungerford (`@olaservo`) are his contacts. A contributor drawn to the shared layer or the terminal tools would approach `@BobDickinson`.